Declining direct access to a customer's production database should come with something the database administrator (DBA) can act on. That deliverable is a draft `CREATE VIEW` limited to the columns needed for the scoped purpose, with every column commented to show which dataset field it feeds. It is handed over in the very turn that contains the refusal, for the DBA to review and take ownership of. This instruction to Claude is part of Tier 4 of the access ladder in Claude for Manufacturing's custom-connector skill.